# Questions and answers: local and hosted marketplaces in Claude Code

A plugin marketplace for Claude Code is a directory or repository with a `.claude-plugin/marketplace.json` file. It can be added from a local directory while you develop it, or from a host once you share it.

**Where does Claude Code read a plugin's files during local testing?**
If the marketplace was added from a local directory and the plugin's `source` is a relative path, Claude Code reads them directly from that directory, for example `my-marketplace/plugins/`.

**Do I have to bump `version` to see my changes in that setup?**
No. Edits apply when the next session starts, or when you run `/reload-plugins` during a session, and the plugin's `version` can stay the same.

**Does it work the same way for people installing from a hosted marketplace?**
It doesn't. When the marketplace lives in a git repository or at a URL, a user who installs a plugin receives a copy in the plugin cache.

**When is a local marketplace ready to be hosted?**
Push the directory to a git host once you can install a plugin from it on your own machine. A passing `claude plugin validate ./my-marketplace` isn't enough evidence, since validation and installation find different problems.

**How do teammates register the hosted marketplace?**
For a GitHub repository they run this in their shell:

```bash
claude plugin marketplace add <owner>/<repo>
```

They can pass the repository URL to the same command instead. After that, they install each plugin by name.